A grant-writing assistant for small nonprofits has been switched from Claude Fable 5.1 to Claude Fable 5.2, and every request succeeds. Its developer now wants to know how much reasoning the drafts really need on the new model.

The last step of this migration answers that: rerun your evals, and include an effort sweep. Adaptive thinking is always on for Claude Fable 5.2, and the effort parameter controls its depth, so a sweep means running the same test set at several effort levels. Begin at `high`, the default for Claude Fable 5.2, then compare other levels against that result.

Watch the long jobs when testing lower settings. On long, multistep tasks, Claude Fable 5.2 sometimes ends a turn before the work is done, and this occurs more often at `low` and `medium` effort.